**A newly deployed Claude Office add-in has not appeared yet**

Less than 24 hours of invisibility after a fresh deployment is not a sign of a fault in the Claude Office add-in. An admin who deployed it for the first time earlier in the day and hears that users cannot see it is still inside the expected window. The debug command in Anthropic's claude-for-msft-365-install plugin labels this case "Normal" and attributes the window to Microsoft's 24-hour SLA for first-time deployment visibility.